**Q: A regulator I care about isn't in reg-feed-watcher's catalog, and its site has no obvious RSS button. How do I find a feed and check that it works?**

The source catalog for the reg-feed-watcher skill, in the regulatory-legal plugin of Anthropic's claude-for-legal repository, starts its process for adding a source with two steps. First, find a feed URL by trying the paths `/rss`, `/feed` or `/news.rss` on the site, or by viewing the page source and looking for this tag:

```html
<link rel="alternate" type="application/rss+xml">
```

Second, validate that the URL returns XML or JSON, either in a browser or with `curl`. After those two steps, the feed is added to the user's regulatory-legal CLAUDE.md configuration.